`stop_reason: "refusal"` is a value that Claude Haiku 5.5 responses can carry on the Claude API. It comes from safety classifiers. Claude Haiku 5.5 has no server-side fallback, so the platform does not hand a refused request on for the application. Code that calls this model should check for the value and decide for itself what happens next.